Top-level automatic caching does not suit a pre-warm request on the Claude API (a call with `max_tokens: 0` that writes the prompt cache before real traffic). It would key the cache to the placeholder user message, which is not part of the real request. An explicit marker solves this. It goes on the last block shared with the real request, either the system prompt or the tool definitions:

```json
"system": [
  {"type": "text", "text": "<large shared prompt>", "cache_control": {"type": "ephemeral"}}
]
```